**I've got analysis tools already installed on my machine and want Claude Science to use them. Doesn't the virtual machine block that?**

By default on a Mac or Windows PC, yes: when Claude Science (beta) runs code through the Claude desktop app, it uses a virtual machine that is separate from your other software. You have another option, though. Claude Science can run code directly on the computer, which lets it use the software installed there.

Direct running works on an Apple silicon Mac, a Linux computer, or a Windows 11 PC. On Team and Enterprise plans, your admin needs to allow it first. The trade-off is protection: your files are less protected when code runs directly than when it runs inside the virtual machine.